**Q: I'm new to the `docx` npm library. To get two lines of text, I can just put `\n` inside my string, can't I?**

No. The docx-js.md tutorial in the docx skill of Anthropic's Resume Generator demo marks this as important: never use `\n` for line breaks. Each line has to be a separate `Paragraph` element that contains its own `TextRun`, the object that holds a piece of text.

The tutorial labels this form as wrong:

```javascript
new TextRun("Line 1\nLine 2")
```

It gives this form as correct:

```javascript
new Paragraph({ children: [new TextRun("Line 1")] }),
new Paragraph({ children: [new TextRun("Line 2")] })
```

So two lines of text mean two `Paragraph` objects, each with the text for its line in `children`.